**Decision Guide: Security Planning Under Trend 8 of Anthropic's 2026 Agentic Coding Trends Report**

Trend 8 starts from the position that agentic coding is changing security in two directions at once. More powerful and better aligned models make it easier to build security into products, and the same capabilities can help attackers scale their efforts. The report's predictions bear on several planning choices.

**If the choice is who performs security work:** Anthropic predicts that, with improved agents, any engineer can become a security engineer able to deliver in-depth security reviews, hardening and monitoring. Such work previously required specialized expertise.

**If the choice is whether specialists are still needed:** The report says they are. Engineers will still need to consider security and consult with specialists, even as building hardened and secure applications becomes easier.

**If the choice is when to address security:** The report points to the start of development. It predicts that threat actors will scale their attacks, because agents are dual-use: they benefit offensive uses as well as defensive ones. Building in security from the start therefore becomes more important for engineers.

**If the choice is how fast detection and response must run:** Anthropic expects agentic cyber defense systems to rise. These automated agentic systems enable security responses at machine speed, automating detection and response so that they match the pace of autonomous threats.

On the overall contest, the report's judgment is that "The balance favors prepared organizations." Teams that use agentic tools to bake in security from the start will be better positioned to defend against adversaries who use the same technology.